**An agent that edits records and reads what others wrote**

Write access changes how much outside text a Claude Managed Agents (beta) agent should see. If it can modify files or records, webpages and search results should come only from sites you run or trust, or the web tools should be disabled. If the outside text arrives as repository files or MCP results, cut the tool list to what the job needs, then examine each MCP tool that writes. Irreversible changes, or a tool that should never run on a tool result's say-so alone, call for per-call approval through `always_ask`.